`make apply`, in the `openshell-policy` demo (anthropics/claude-quickstarts), runs `ant apply` on `agents/` and `environments/`, which hold the demo agent, the reviewer and an environment for each. It then maps the worker environment to the `hello` profile. Afterwards the user mints a key for that environment in the Console (Environments, the new environment, Keys) and puts it in `.env`. The README considers a file fine for the demo and says to use a secrets manager in production.

```sh
make apply
cp .env.example .env    # uncomment ANTHROPIC_ENVIRONMENT_KEY= and set it
```